A test suite that needs a database has three pre-installed options when an agent runs it in a `cloud` environment of Claude Managed Agents (beta). Two are server-based, and both servers are stopped by default, so having the software on disk does not mean anything is accepting connections. Those two are Redis 7, with its `redis-cli` client, and PostgreSQL 16, with `psql`. The third is reached from code through language bindings like Python's `sqlite3` module: SQLite.